**Briefing for Legal Leadership: Reading a Feature Risk Assessment**

A feature risk assessment drafted by the `feature-risk-assessment` skill in Anthropic's `product-legal` plugin is a draft for attorney review. It opens with a single paragraph explaining what the feature does, what is new, and why it was escalated. The risks come second. Four more parts follow, for six in total: regulatory landscape, precedent, options and recommendation. Two of those four are conditional.

**Regulatory landscape may be absent.** The skill includes it only when a regulator is actively interested in the space. Where it appears, expect three points: which regulator and its recent statements or actions, how the feature would look to that regulator, and "Whether we'd rather they hear about it from us or from a headline".

**Precedent appears if there is any, and carries limited weight.** The part asks whether another company has done something similar and what happened. An uneventful outcome is "useful, not dispositive". A bad outcome prompts two further questions: what was different about that company's situation, and does it apply here? The skill cautions against overweighting precedent, on the grounds that regulators change priorities and that one company getting away with something doesn't mean the next one will.

**Options are few and realistic.** There are 2-3 of them, tabulated under Option, Description, Risk reduction and Cost. The template runs from A (ship as designed) through B (ship with a mitigation) to C (don't ship a component).

**The recommendation commits to one option.** It acknowledges the trade-off and states the reasoning, the remaining risk, why that risk is acceptable, and who accepts it. When the honest answer is "not my call", the document identifies the person who decides and the information that person needs.